# How the Claude Compliance API describes an edited environment

The Claude Compliance API lists an organization's activities at `GET /v1/compliance/activities`. Several activity types concern environments, which can be hosted by Anthropic (a cloud environment in Claude Code), self-hosted on the customer's infrastructure, or stand for a machine the customer runs, such as a laptop. An edit to an environment appears as an `EnvironmentUpdated` object whose type is `environment_updated`.

The object has three required parts: `actor`, `environment_id` (the tagged ID of the updated environment) and `updates`, an array of the field-level changes applied in that update. The fields `id`, `created_at`, `organization_id` and `organization_uuid` are optional.

Nine kinds of entry can occur in `updates`, told apart by their own `type`: `name`, `description`, `visibility`, `network`, `metadata`, `init_script`, `environment_variables`, `packages` and `products`. They differ in how much they disclose.

The `name` and `description` entries say the least. Each marks that the field changed, and the text of the name or description is never recorded:

```json
{ "type": "name" }
```

A `metadata` entry adds two numbers, the key count before and after the change, and records nothing else about the metadata:

```json
{ "type": "metadata", "previous_num_keys": 2, "current_num_keys": 3 }
```

A `visibility` entry can carry the actual values on both sides of the change. Its `previous_scope` and `current_scope` fields take `"account"`, `"organization"` or `"unspecified"`, and both are optional and nullable:

```json
{ "type": "visibility", "previous_scope": "account", "current_scope": "organization" }
```